Every Terraform run at a furniture retailer starts with a hand-written shell script that tries to confirm whose Claude credentials are loaded, because contractors often have keys from other clients in their shells. The script is brittle and people skip it.

The Anthropic Terraform provider performs this check itself. The `organization_id` argument in the provider block pins the configuration to one organization, and before planning or applying anything the provider verifies that its credentials belong there. On a mismatch it stops:

```text
the configured credentials belong to organization 11111111-..., but the
provider is pinned to organization_id = 00000000-...; refusing to plan or
apply. Use credentials for that organization or update organization_id
```

The message offers two fixes. A contractor holding another client's key switches to the retailer's credentials. If the pinned ID is the wrong one, the team corrects `organization_id` instead.